After a long holiday, Hana, a platform engineer, finds dozens of outdated plugin listings in her team's marketplace. She worries that an automatic update will pull in something broken, and that it will try to change everything in one night.

The `bump-plugin-shas` GitHub Action, from the anthropics/claude-plugins-community repository, guards against both. It processes stale entries, those whose pinned commit SHA no longer matches upstream, only up to the `max-bumps` input, which defaults to 20 per run. For each one it clones the plugin at the new SHA and runs `claude plugin validate` on it, the same check that step 30 of the companion `validate-plugins` action would run. Entries that pass are updated in `marketplace.json`. Entries that fail validation are skipped and listed in the run summary, where Hana can see which plugins were held back.

```yaml
with:
  max-bumps: 20
```